The creator of a tabletop role-playing companion wants the agent to remember world lore, house rules and each player's history across game nights. Its tools run on the creator's own machine, and she expects that to need special setup at session creation.

It doesn't. In Claude Managed Agents (beta), persistent notes belong in memory stores, and a session on a self-hosted environment attaches them just as a cloud session does, through `resources` at session create. In Python:

```python
resources=[
    {"type": "memory_store", "memory_store_id": lore_store_id, "access": "read_only"},
]
```

One session accepts up to 8 stores, so a separate store for each of twelve players would not fit.

On her machine, the Python, TypeScript or Go SDK worker downloads and syncs the stores; the `ant` CLI worker does not mount them. Self-hosted stores are unavailable on Claude Platform on AWS and Claude Models on Google Cloud (Anthropic managed).